Spend limits, credits, and extra usage for a Claude Enterprise organization appear on the Usage page of organization settings, while invoices, seats, addresses, and plan details appear on the Billing page. A member whose role is "Custom" reaches both pages through a single grant. One of their custom roles must include the admin permission called Billing, and either level works, the read-only View or the read-write Manage.